**Swap the Claude model ID on the final day?**

*It's a one-line change. Why not flip from our deprecated Claude model the night before it retires?*

The edit is small, but it leaves no time to learn how the new model handles your work. Anthropic suggests testing your application thoroughly on the new model well before the retirement date, since that is how you measure the replacement's performance on your own tasks. Starting early also lets you compare candidates: you can move to the recommended replacement Anthropic names or to any other active model. The hard requirement is that all usage has migrated before the retirement date, because requests to the model fail after it is retired. Anthropic's migration guides give specific instructions for moving to the latest Claude models.